Two conditions justify an `@here` mention in the StockPilot workshop's `ops` channel. One is a stockout, already happening or imminent, on a top-100 SKU; the other is a supplier delay that leads to a stockout within 7 days. The example given is "0 on hand at WH-EAST, network out in <1d". Weekly reports, cycle-count adjustments, reorder recommendations and low-stock alerts go to plain `ops`, the default destination for nearly all messages. Both rules are rows in the routing table of the notify-templates skill.